Getting from a product, an audience insight or an editorial brief to several distinct ideas for Instagram Reels is a task covered by the Claude marketplace plugin Instagram Reels Skills - Automations.app. The concepts that result carry three elements: a visible payoff, proof, and production constraints. Within the plugin, the skill responsible for this concept work is called reels-concept-angles.